Suppose a model gateway takes a single long-lived key and looks for it in the `x-api-key` header. For a self-hosted Claude Managed Agents server on the `gateway` provider, store the key in an environment variable and write only that variable's name in the settings. The header must be named too, since the server otherwise sends `Authorization: Bearer <key>`. Both choices are made in `inference.credentials`, through `env` and `send_as`:

```yaml
credentials:
  supplier: env
  env: { var: LLM_GATEWAY_KEY }
  send_as: { header: x-api-key }
```